A Claude Managed Agents deployment that has no schedule is not archived automatically when its agent is deleted. One that has a schedule lasts until its next scheduled run, at which point it is archived. Archiving the agent instead of deleting it has a more direct effect: the deployment is archived as a result, and subscribers to the beta webhooks receive `deployment.archived`.